**Marketplaces in Claude Code**

Marketplaces host and distribute collections of plugins for Claude Code. A plugin is a bundle of Claude Code features that can be shared. The two operate at different levels: a plugin gathers a feature set together, and a marketplace holds a collection of plugins and distributes it. Together they are how Claude Code's extension features get packaged and distributed. Setup instructions, examples, and configuration options for marketplaces appear in their own guide.